**`"alwaysLoad": false` on an MCP server**

`"alwaysLoad": false`, set in a server's entry in your Claude Code MCP configuration, keeps all of that server's tools behind tool search, so they load on demand. This includes tools that the server's author marked to load upfront with `"anthropic/alwaysLoad": true` in the tool's `_meta` object. Leaving `alwaysLoad` out has a different result: those marked tools load upfront. The setting requires Claude Code v2.1.287 or later.

```json
{
  "mcpServers": {
    "core-tools": {
      "type": "http",
      "url": "https://mcp.example.com/mcp",
      "alwaysLoad": false
    }
  }
}
```